A Go backend for a solar panel installer has a running conversation with its proposal-drafting assistant, and the developer is hunting for the method that passes input into it.

In Claude Managed Agents, that conversation is a session, and input reaches it as events. The Anthropic Go SDK sends them with `client.Beta.Sessions.Events.Send`, in the `Beta` namespace. The call takes the context, the session ID and `anthropic.BetaSessionEventSendParams`, whose `Events` field is a slice of `anthropic.BetaManagedAgentsEventParamsUnion`.

```go
func send(ctx context.Context, sessionID string, events []anthropic.BetaManagedAgentsEventParamsUnion) error {
    _, err := client.Beta.Sessions.Events.Send(ctx, sessionID, anthropic.BetaSessionEventSendParams{
        Events: events,
    })
    return err
}
```

Each element sets a variant of the union. `OfUserMessage` carries a user message, and `OfUserToolConfirmation` answers a tool call that paused for approval, so one helper serves both. If the backend reads the session's event stream, it opens that stream before sending the message, because the stream only delivers events that occur after it opens.